**Why `metadata` and `stats` are missing from listed sessions on Amazon Bedrock**

To read a Claude Managed Agents session's `metadata`, `stats`, full `agent` or complete resources on Amazon Bedrock, retrieve that session by its `id`; List Sessions (GET `/anthropic/v1/sessions`) does not supply them. Among resources, a list entry includes memory stores alone, and each one appears as a type tag plus two IDs. The beta API calls this shortened entry `BetaManagedAgentsBedrockSessionListItem`.